**When I change a credential on a Claude Tag Bundle, do I have to send the secret again every time?**

It is required in two cases. Update Bundle Credential in the beta Claude Tag API needs the secret if the update lets the credential match requests that it did not match before, or if it changes a setting in `auth`.

```
POST /v1/organizations/claude_tag/bundles/{bundle_id}/credentials/{credential_id}
```

The credential keeps its identifier, and a field you leave out is unchanged. The update is all or nothing: if any field is refused, no field is stored. A credential whose `read_only` is true is changed in claude.ai instead.